For a quick web lookup, such as finding the latest Python release notes, a Claude user can type a slash command instead of phrasing a full request:

```
/search latest Python release notes
```

Everything after the command name is the query. This `/search` command comes with Nimble, the Claude marketplace plugin that gives Claude the ability to fetch, search, scrape and crawl the live web.